**Q: Python example for registering a GCS bucket for Claude customer-owned storage?**

With the Anthropic Python SDK, the Admin API call for Enterprise Frontier Safeguards (beta) customer-owned storage sits under `client.beta.organization.external_storage`. Pass a display name and a `provider_config` that describes the Google Cloud Storage bucket:

```python
client = anthropic.Anthropic()

storage = client.beta.organization.external_storage.create(
    display_name="Claude retention",
    provider_config={
        "type": "gcp",
        "project_number": "123456789012",
        "bucket_name": "acme-claude-retention",
        "region": "us-east5",
    },
)

print(f"id: {storage.id}")
print(f"status: {storage.status.type}")
```

The call returns an External Storage, which is Anthropic's record of the bucket rather than the bucket itself. Read `storage.id` for the identifier that later setup steps need, and `storage.status.type` for the record's current status. Substitute your own project number, bucket name, and region.